**Sending `anthropic-beta` to the Connectors API**

The `anthropic-beta` header, set to `ce-connectors-2026-09-16`, belongs on each read request to the Connectors API, a beta part of the Admin API for Claude Enterprise (unavailable with HIPAA readiness enabled). Omitting it yields 404 Not Found. The `organization_id` query parameter chooses the organization exactly as in Plugins API reads, taking a linked organization's UUID or `org_`-prefixed ID.

```bash
curl --fail-with-body -sS \
  "https://api.anthropic.com/v1/organizations/connectors?organization_id=91012d09-e48b-438e-a489-1bebfd8fa6f9" \
  -H "x-api-key: $ANTHROPIC_COMPLIANCE_ACCESS_KEY" \
  -H "anthropic-version: 2026-10-21" \
  -H "anthropic-beta: ce-connectors-2026-09-16"
```